`extra_query`, `extra_body`, and `extra_headers` are request options in the Anthropic Python SDK for explicitly sending an extra parameter, including an undocumented one. A value passed through them overrides a documented parameter that has the same name. For security reasons, pass only trusted input data. Here `my_param` is a placeholder name:

```python
from anthropic import Anthropic

client = Anthropic()

message = client.messages.create(
    max_tokens=1024,
    messages=[{"role": "user", "content": "Hello, Claude"}],
    model="claude-opus-5-6",
    extra_body={"my_param": True},
)
```